Earnings season is hard on a business reporter who files on deadline. A company posts its quarterly results, his editor wants a story within the hour, and every number he prints has to be traceable to the company's own document.

The Fiscal.ai connector for Claude addresses both the clock and the fact-check. Its Claude marketplace listing says that Fiscal.ai delivers fundamental metrics and ratios minutes after earnings are reported, and that every figure can be verified through direct links to the source filing. The speed claim covers the deadline. The links cover accuracy, because the reporter can follow one from a figure to the filing it came from and confirm the number before quoting it. Both claims are the listing's own. He would get the connector by choosing "Add to Claude" on the Fiscal.ai listing.